Installing npm or PyPI packages and calling MCP servers, while other outbound traffic stays blocked, takes a cloud environment with `limited` networking in Claude Managed Agents (beta). An environment is the container template that a session references. Both permissions default to `false`, so the TypeScript SDK request turns them on inside `config.networking` when it calls `client.beta.environments.create`:

```ts
const env = await client.beta.environments.create({
  name: "my_env",
  config: {
    type: "cloud",
    networking: { type: "limited", allow_package_managers: true, allow_mcp_servers: true },
  },
});
```

No `allowed_hosts` are listed here, so `web_fetch` and `web_search` return no pages or search results in this environment.